Release week at an event-ticketing company, and Gabriel's checklist has a single line for getting into Claude's directory: send in the finished package. His manager asks where the company will find a dashboard for the hosted integration afterward, and Gabriel has no answer.

The checklist needs two submissions. When listing a Claude plugin in the directory, the developer submits the server too:

1. The plugin, submitted as a plugin bundle.
2. Its MCP server, the hosted server that the plugin points at, submitted as an MCP connector.

Submitting the server as a connector gives the organization the connector's listing and its dashboard, and it lets the organization pair the two listings. Both go in from the developer portal at claude.ai/directory/manage. Anyone on a paid Claude plan can submit, and on Team and Enterprise plans an Owner submits.